**Joining a Zoom Video SDK session as host or participant**

Whether someone enters a Zoom Video SDK session as host or as participant is set by a single number in the session token: 1 for a host, 0 for a participant. The React example in the Zoom plugin for Claude asks its backend for a host token by sending 1:

```typescript
body: JSON.stringify({ sessionName, userName, role: 1 })
```

The backend copies that number into the JWT payload, where the field is named `role_type`.